"You have reached the maximum daily rate limit for this API. Refer to the response header for details on when you can make another request." is the message Zoom sends once a daily limit is used up. Exceeding a per-second limit yields "You have reached the maximum per-second rate limit for this API. Try again later." The code is 429 either way, as the Zoom Plugin's REST API rate-limits reference documents.